The `disabled` thinking type on Claude Opus 5 comes with an effort ceiling. In the Anthropic PHP SDK, `thinking: ['type' => 'disabled']` is accepted when the effort, set through `outputConfig:`, is `high` or lower. Combined with `xhigh` or `max`, it returns a 400. Because Claude Opus 5 defaults to `high`, a request that sets no effort stays within the limit.

```php
$message = $client->messages->create(
    model: $model, // Claude Opus 5
    maxTokens: 16000,
    thinking: ['type' => 'disabled'], // effort high or lower only
    messages: [['role' => 'user', 'content' => 'Translate "good morning" into French.']],
);
```